The `thinking` parameter of the Claude API (spelled `Thinking` in the C# and Go SDKs) has a model-dependent default. Leaving it out of a request produces one of two results:

* Claude 5 and later models and Claude Mythos Preview: thinking is on.
* Other models: thinking is off.

Turning thinking off is a separate question. Whether a given model allows it, and at which effort levels, varies from model to model.